Oren, a research librarian, is testing whether an assistant can search his catalogue and return facts. His test questions ask about famous papers and well-known scientists, and he cannot tell whether a correct answer came from a search at all.

The audit guide of Anthropic's eval-audit-and-sweep skill, from the anthropics/cwc-workshops repository, lists this check as answerable from memory. Tasks about real, named entities, such as a specific person, repository, paper or event, may be answerable from a model's parametric memory, the knowledge it already holds, even though the intent is to test a skill like retrieval or tool use. If the goal is to measure whether the model can do the work, the guide says the subjects need to be obscure enough, or synthetic enough, that recall alone does not carry the task. Oren's questions need little-known or made-up subjects.